Data in the Claude Enterprise Analytics API falls into four groups:

- **User activity:** daily metrics per user.
- **Activity summaries:** organization-level daily, weekly, and monthly active users, seat counts, and pending invites.
- **Project, skill, and connector usage:** adoption breakdowns that include classic projects and the new projects experience.
- **Cost and usage reports:** these apply to usage-based Enterprise plans, and on seat-based plans they reflect usage credits only.